**Once my LlamaIndex engine is built with Claude behind it, how do I actually ask it something and get the text out?**

Await `aquery` and read `response.response`. The Claude Cookbook SubQuestionQueryEngine recipe (March 1, 2024) uses this asynchronous Python pattern both for engines over a single filing and for the `SubQuestionQueryEngine`, which splits a question across several documents:

```python
response = await lyft_engine.aquery(
    "What is the revenue of Lyft in 2021? Answer in millions with page reference"
)
print(response.response)

response = await sub_question_query_engine.aquery(
    "Compare revenue growth of Uber and Lyft from 2020 to 2021"
)
print(response.response)
```

In a Jupyter notebook, the recipe runs `nest_asyncio.apply()` first, because Jupyter already has an event loop running.